**Vault (Claude API, Managed Agents beta)**

A vault is a resource in the Managed Agents beta of the Claude API that stores credentials for use by agents during sessions. The API represents it as the `BetaManagedAgentsVault` object, whose `type` field is `"vault"`. Each vault carries a unique ID with the `vlt_` prefix, a human-readable `display_name`, and a `metadata` map of string key-value pairs. A `POST` request to `/v1/vaults` creates one.